**Q: My tool produces a chart image, but I believed tool results had to be strings. Do I need to describe the chart in words?**

No, you can return the image itself. In the Claude Messages API, the `content` of a `tool_result` block is either a string or an array of blocks. The array accepts six block types: text, image, `search_result`, document, `tool_reference` and `browser_state`.

```json
{
  "type": "tool_result",
  "tool_use_id": "abc_123",
  "content": [
    {"type": "text", "text": "Sales by month"},
    {"type": "image", "source": {"type": "base64", "media_type": "image/png", "data": "<base64 data>"}}
  ]
}
```

The block also has a `tool_use_id`, a string matching `^[a-zA-Z0-9_-]+$`. Both `content` and `cache_control` are optional, so a `tool_result` without any `content` fits the schema.